**Choosing where a permission setting is saved in VS Code**

When Claude Code shows a permission request in VS Code, a user may want the resulting setting kept for this project, for all projects, shared with team, or for the session only. Picking among those four options became possible through a clickable destination selector, which the Claude Code VS Code extension gained in release 2.1.3.